**`max_tokens` reached, yet nothing to resume with**

A developer asks Claude for a long response in a set output format, the response hits `max_tokens`, and no resumption token comes back. The request's own settings may explain it. An output format reduces the number of places where a turn is able to pause, and a strict tool has the same effect. These are examples, and other requests can be affected as well. The result is known as a stop with no token, one of the considerations for Resumable Messages, in beta on the Claude API under the `resumption-2026-10-08` header.